A log of raw server-sent events from `claude-opus-5-6` might show a thinking block open, then a gap in which the only thinking events look like this:

```sse
event: content_block_delta
data: {"type": "content_block_delta", "index": 0, "delta": {"type": "thinking_delta", "thinking": ""}}
```

That gap is normal in the Claude Messages API. Claude Opus 5.6 holds back its reasoning summary until the reasoning is over, and Claude Sonnet 5.6 does the same. The behavior belongs to requests that set `display: "summarized"` in the `thinking` parameter, the option that asks for a summary of Claude's reasoning.